**Two puzzles: my Claude Files API responses never contain `expires_at`, and I was told every upload must declare a MIME type. Are these related?**

They are, since both describe requests that carry the `files-api-2025-04-14` beta header. With that header, file objects don't return `expires_at`, and `Content-Type` on the uploaded file part is required.

The Files API is out of beta, and without the header both points flip. Every file object includes `expires_at`, the expiration timestamp, with `null` meaning the file has no expiration. `Content-Type` on the file part becomes optional, and the API detects the type when you omit it. Removing the header also changes list pagination to `page` and `next_page`, so check that code too.